"I'd delegate this, but I have opinions about it." That is how Hannah, a nonprofit's development director, describes her annual donor report. The job has many steps and she wants help with it, yet she knows things about tone and emphasis that she wants to contribute herself.

In Claude Cowork, the option that suits her is working alongside Claude. Claude Cowork lets a user delegate complete, multi-step work, and working alongside Claude is the choice for times when the user wants to provide input on the task. Hannah can hand over the report and still take part, adding her views on tone and emphasis.

The other way of working in Claude Cowork is to let tasks run on a schedule. That option is meant for times when the user's attention is on other priorities, which does not describe Hannah's donor report.